Automatic purchases of API credits can occur after a Pro, Max, or Ultra subscriber accepts the API credit option in Claude Code and the credit balance drops low. Claude Code does not control those purchases. They come from an independent, optional setting in the Claude Console account called auto-reload, which matters only once a user has opted to use API credits. Checking whether it is on, or changing it to prevent automatic purchases, happens in Console Billing settings.